**Handling a really large image, such as a long receipt**

Suppose a picture is very large, like a photo of a long receipt, and you want Claude to answer a question about it. Cut the picture into several parts, encode each part as a separate `image` content block, and put all the blocks in one Messages API message before the question. Since Claude can reason over multiple images in a prompt, it works from the pieces together. The Claude Cookbook's May 8, 2024 vision notebook, whose code uses `claude-opus-5-5`, recommends this approach and describes it as splitting the image into chunks.